**Which scopes does a pilot-group plugin rollout need across linked organizations?**

*Claude Enterprise, several linked orgs, Plugins API. One key or two?*

Either works, provided the key that writes was created in the right place. The rollout needs two scopes on Enterprise Admin API keys: `read:rbac_groups` for looking up the group with `GET /v1/organizations/rbac_groups`, and `write:plugins` for changing the plugin's installation settings.

The constraint is that `write:plugins` acts only on the organization in which its key was created. With several linked organizations, you have two choices. Create a single key in the organization that holds the plugin and give it both scopes, or keep your lookup key and use a second key, created in the plugin's organization, for the write steps.